An empty renewal register has nothing to report on, but a team with a connected contract lifecycle management (CLM) system can fill it in bulk. In that situation Claude is told to offer a scan of the CLM that finds active agreements carrying renewal dates and loads them all into the register. This is Mode 3 of renewal-tracker, a skill in the commercial-legal plugin of Anthropic's claude-for-legal repository.